**Q: Generated test values from Claude come back as one string. How do I get them into a dict per variable?**

Match an XML tag named after each variable. The Claude Cookbook recipe "Generate synthetic test data for your prompt template" uses this Python loop, where `result` is Claude's response text and `variables` holds the names of the template's `{{double-brace}}` placeholders:

```python
extracted_variables = {}
for var in variables:
    var_match = re.search(f"<{var}>(.*?)</{var}>", result[result.index("<variables>") :], re.DOTALL)
    if var_match:
        extracted_variables[var] = var_match.group(1).strip()
```

The slice `result[result.index("<variables>") :]` limits the search to text from the `<variables>` tag onward, so anything earlier in the response is ignored. For a variable called `QUESTION`, the pattern captures what sits between `<QUESTION>` and `</QUESTION>`, across multiple lines. A value is stored, trimmed of surrounding whitespace, only when its tag is found. Otherwise that key is left out of the dictionary.